Looping over citations without a null check is unsafe in C# code that reads Claude API responses. When a block of response text refers to no supplied passage, the C# SDK represents that with null rather than with an empty list. The property concerned is `TextBlock.Citations`, and the null-coalescing operator `??` guards it in a single expression.

```csharp
foreach (var text in response.Content.Select(b => b.Value).OfType<TextBlock>())
{
    int count = 0;
    foreach (var citation in text.Citations ?? []) count++;
    Console.WriteLine($"{text.Text} ({count} citations)");
}
```